Building an itinerary, finding inspiration and keeping a whole trip organized in one place are the three planning tasks that one Claude marketplace listing says its plugin supports. The listing addresses travelers who book in advance as well as those who want last-minute ideas, and it opens with the words "Plan your trip with ease". The plugin described this way is GetYourGuide, whose tagline is "Book Tours & Activities".